**Handing an ECDSA log key to off-the-shelf tooling**

A team that already uses tlog-tiles software can feed it a key from the Compliance API's beta Access Transparency transparency log, on two conditions. The software must support ECDSA note keys, and the `log_keys` entry must have the algorithm `ecdsa_p256_sha256`. The field to pass is `verifier_key`, shaped `<origin>+<key_hash>+<base64 key>`. In Go, a module that meets the first condition and takes the string is `github.com/transparency-dev/formats`.